**`client.beta.sessions.events.send` doesn't wait for an interrupt**

`client.beta.sessions.events.send`, the Python SDK method that delivers events to a Claude Managed Agents (beta) session, returns as soon as the events are queued. That holds for `user.interrupt`, the event that stops a running agent. While the agent has yet to apply it, the session is still `running` and the interrupt's `processed_at` timestamp has no value: `null` in JSON, `None` in Python and Rust, `nil` in Ruby, `Optional.empty()` in Java, and `time.Time{}` in Go.

```python
client.beta.sessions.events.send(
    session.id,
    events=[{"type": "user.interrupt"}],
)
# Returns once queued; the session may still be running.
```